The sales director at a hotel chain wants the company's first AI experiment to be an assistant that talks to guests about their bookings, since it has the largest projected payoff on the list. Keiko, who chairs the selection committee, wonders whether payoff should settle the matter. According to Anthropic's Enterprise AI Transformation Guide, it should not.

The second of the guide's two critical guidelines for choosing a pilot is to prioritize projects where failure creates minimal business disruption. In practice this means avoiding customer-facing applications and mission-critical processes for initial pilots "regardless of their potential value". The guest assistant is customer-facing, so the guideline rules it out as an initial pilot however attractive the projection is. Keiko would look instead for a candidate whose failure the business could absorb with little disruption, and check it against the first guideline, clear ROI.